Daniel teaches himself programming on a Linux laptop and worries that a cleanup script with an empty variable could wipe out his home folder while Claude is working. He wants to know whether anything stands between such a script and his files.

Claude Code 2.1.347 (December 14, 2026) added a check on macOS, Linux and WSL that refuses to `rm` your home folder, the whole disk or a top-level system folder. It applies even when the deletion is inside a script, which is the case that Daniel fears.

The check has two exceptions: it does not apply on self-hosted runners or with a temporary config folder. Windows received a narrower check in 2.1.348 (December 15, 2026), which refuses an `rm` of your home folder typed directly in a Git Bash command, though not one in a script, `bash -c` or PowerShell.